The command-development skill, one of seven skills in Anthropic's plugin-dev toolkit, sets out a development workflow of five steps for building a Claude Code slash command. The author first designs the command, second creates the file, third adds frontmatter (the YAML block at the top of the Markdown file), fourth tests the command, and fifth refines it.